Beta headers gate the two computer use tool versions that came before Claude's `computer_toolset_20260801` toolset. Each version is in beta and needs its own header on every request:

| Tool version | Beta header |
| --- | --- |
| `computer_20251124` | `computer-use-2025-11-24` |
| `computer_20250124` | `computer-use-2025-01-24` |

For the newer of the two, the header reads:

```
anthropic-beta: computer-use-2025-11-24
```

The requirement comes from the computer use tool alone. Bash and text editor tools in the same request don't need it.